For a small starting point with Claude Managed Agents, a coding agent on `claude-opus-5-6` can have the agent toolset enabled, `web_fetch` and `web_search` disabled, and permissions set to `auto`, under which a call can pause for approval. No system prompt appears in this minimal version. The Python call that creates it is the beta method `client.beta.agents.create`.

```python
toolset = {
    "type": "agent_toolset_20260401",
    "default_config": {"enabled": True, "permission_policy": {"type": "auto"}},
    "configs": [
        {"name": "web_fetch", "enabled": False},
        {"name": "web_search", "enabled": False},
    ],
}

agent = client.beta.agents.create(
    name="Coding Assistant",
    model="claude-opus-5-6",
    tools=[toolset],
)
```